**I set `max_concurrent_calls` to 8 and a single-thread session still runs tools serially. Bug?**

That is the intended behavior. In self-hosted Claude Managed Agents (beta), `max_concurrent_calls` on the SDK's `EnvironmentWorker` (TypeScript: `maxConcurrentCalls`; Go: `MaxConcurrentCalls`) limits how many of a session's tool calls run at once. A value above 1 lets calls from different session threads overlap, while calls within one thread still go one at a time.

Sessions with async tools are the exception. There, the only calls in a thread that wait for each other are calls to the same built-in tool. The built-in `write` and `edit` tools count as one tool for this rule, so a `write` call and an `edit` call from that thread don't overlap.